Engineers spend 60-70% of their time on planned feature work, according to a common rule of thumb that accompanies a simple method for estimating team capacity. The method takes the engineer count and the time period as its starting point, removes known overhead (meetings, on-call rotations, interviews, holidays and PTO), and accounts for the ramp time of new members. Both the method and the cited figure appear in the roadmap-update skill of the Product Management plugin in anthropics/knowledge-work-plugins.